Hoping to speed up a water-quality dashboard, a Python developer rewrote the slow sensor-export function with `async def` and swapped `@beta_tool` for `@beta_async_tool`. The expectation was that Claude (`claude-opus-5-6`) would go on summarizing other readings during the export. It still pauses every time.

Two different things share the word "async." The `@beta_async_tool` decorator is what the Python SDK's tool runner (beta) uses with the async client, and it concerns functions in the developer's own code. Async tools is a separate Messages API feature on Claude Platform that lets Claude keep working while a slow tool runs. The two are unrelated, so declaring a function async doesn't turn the feature on.

Under the tool runner, Claude waits for each tool's result however the function is defined. To get the behavior the dashboard wants, the developer has to use async tools in a hand-written loop.